**I wrote the `org_…` value into `metadata.tenant_uid` for Security posture events since it looks like our org's ID. Fine?**

That is the wrong one of the two. A Security posture activity from the Claude Compliance API has both `organization_id` and `organization_uuid`, and the mapping to the Open Cybersecurity Schema Framework (OCSF) 1.6.0 separates them. The tenant attribute, `metadata.tenant_uid`, takes `organization_uuid`. The `org_`-style value in `organization_id` goes to `unmapped.organization_id`. Both are copied unchanged. With sample values:

```json
{
  "metadata": { "tenant_uid": "91012d09-e48b-438e-a489-1bebfd8fa6f9" },
  "unmapped": { "organization_id": "org_01JuY4bkwkH1x4PodBJaWmh2" }
}
```